**Code review: adopting the Redis reference session store**

A pull request copies `redis_session_store.py`, the Redis reference `SessionStore` adapter of the Claude Agent SDK for Python, into a service that runs on Redis Cluster. It adds a helper that derives the project key, which is the part of each Redis key that identifies the project.

```python
def make_project_key(team: str, repo: str) -> str:
    return f"{team}:{repo}"
```

**Comment 1: the helper puts `:` in the key.** This adapter uses `:` as its key separator. A `project_key` or `session_id` derived outside the SDK must not be able to contain it, because collisions would mix data across keys. The SDK's own `project_key_for_directory()` and its UUID session IDs are already safe, so prefer those or change the helper.

**Comment 2: no hash tags for Cluster.** Keys that share the `{project_key}:{session_id}` prefix should hash to the same slot. On Redis Cluster, wrap them in `{...}` hash tags.

**Comment 3: eviction is not addressed.** Eviction silently drops session data. Set `maxmemory-policy noeviction`, or give the store a dedicated DB.

**Comment 4: nothing limits growth.** The adapter's lists are unbounded. If sessions should expire, implement a TTL with `EXPIRE` in a subclass.

**Comment 5: the copy has no conformance test.** The hash tag and TTL changes alter the adapter, so check it against the protocol's behavioral contracts with the harness that ships in the SDK:

```python
import pytest
from claude_agent_sdk.testing import run_session_store_conformance

@pytest.mark.anyio
async def test_my_store_conformance():
    await run_session_store_conformance(lambda: MyStore(...))
```

Replace `MyStore(...)` with the constructor call for the service's store. The harness demonstrates correctness only and says nothing about resilience, so a load test at expected throughput is also needed before release.